**Is a spend limit an instant hard stop?**

*I'm treating my spend limit on Claude Models on Google Cloud (Anthropic managed) as a guarantee: the moment we cross it, calls fail and we owe nothing more. Safe assumption?*

No, you can overshoot. Recent usage can take a few hours to count, so requests may keep succeeding for a while after you have passed the threshold. You pay for that extra usage too.

The delay affects both kinds of ceiling: the monthly spend cap that comes with the Start, Build, and Scale usage tiers, and any limit you set yourself in the Claude Console. If your budget is firm, set your limit far enough below it to leave room for a few hours of traffic that hasn't been counted yet.